# Questions from a team automating Claude Code with plugins

The team's script runs Claude Code non-interactively, loads two local plugins and lets Claude change files:

```bash
claude -p "Apply the lint fixes" \
  --plugin-dir ./plugins/lint --plugin-dir ./plugins/format \
  --allowedTools "Read,Edit,Write" \
  --output-format stream-json --verbose --include-partial-messages
```

**One of our two plugin directories didn't load. Which one?**
Look at `plugin_errors` in `system/init`, the stream event that reports session metadata. If the `--plugin-dir` directory or archive itself failed to load, its entry has a `path` key with the resolved absolute path. That key exists on Claude Code v2.1.283 or later.

**We also install marketplace plugins. How do we spot a failed install?**
With `CLAUDE_CODE_SYNC_PLUGIN_INSTALL` set, watch the `system/plugin_install` events. A `status` of `failed` reports one marketplace, with the marketplace in `name` and the failure message in `error`. A `status` of `installed` is the per-marketplace success and also carries `name`.

**Does `completed` tell us how each marketplace fared?**
`started` and `completed` only mark the beginning and end of the overall install. The outcome for each marketplace comes from the `installed` and `failed` events between them.

**Can Claude now touch any file without asking?**
No. Listing `Read`, `Edit` and `Write` in `--allowedTools` removes the permission prompt for reading, editing and creating files, but exceptions remain, including writes to protected paths and reads from network paths.

**Are those three the only tools Claude can call?**
They are the ones pre-approved by the flag. Another tool's call still runs provided it needs no approval. For a job that must also run tests, the list would be `--allowedTools "Bash,Read,Edit,Write"`.